The Real-Time Supervisor Dashboard scenario belongs to the Zoom Phone skill of the partner-built Zoom plugin for Claude in Anthropic's `knowledge-work-plugins` repository. It draws on `phone.*` webhooks and on call events. A webhook is a notification that a service sends to an application when something happens. From those inputs the dashboard tracks four things: active calls, misses, rejects and queue pressure.